**A region picker and the missing sign-up step**

If your Claude connector asks users to choose a region before it connects, they won't be offered sign-up through Claude. Any form displayed in Claude ahead of the connection has that effect, including a field for a server URL or another required field. The offer is also absent for people who set up your server as a custom connector, and whenever the button label is **Re-authorize** or **Reconnect** (after a failed connection, for instance). What's being skipped is the **Continue with Claude** dialog box of sign-up from your connector, currently in beta.